Web search results on the Claude API are counted as input tokens. They count during the current turn, while Claude keeps running further searches, and they count again as input in later turns of the conversation. The token cost of the web search tool is therefore not limited to the moment a result first arrives, and it comes in addition to the fee of $10 USD per 1,000 searches.